Complaints reach Omar, a workspace owner at a marketing firm: Claude chimes in too often in Slack. His first instinct is to uninstall it, but he suspects there is something gentler.

Claude Tag, the Claude app in Slack, can be stopped in six ways, from quietest to most complete:

1. Ask it to stay quiet.
2. Remove it from the channel.
3. Turn off the scope's switch (a scope is a channel, a workspace, or the whole organization).
4. Remove the channel's scope.
5. Delete the bundle, which revokes its credentials.
6. Uninstall the app.

The first three don't delete any data, while the last three each delete something, so Omar can start at the top. For channels Claude should never join, none of the six is the right tool: an admin adds a blocked channel pattern, which keeps Claude out of channels by name ahead of time.